**Porting an agent from the Claude API to Bedrock Mantle: do inline tool definitions carry over?**

*Today we send complete definitions inside `tool_addition` blocks to give Claude new tools between turns.*

They don't carry over. Bedrock Mantle, like Vertex, has a single beta header for mid-conversation tool changes, `mid-conversation-tool-changes-2026-07-01`, and it works by reference only. Full definitions require `inline-tools-2026-09-15`, which those two platforms don't offer.

Declare every tool you may add in `tools[]` from the start, with `"defer_loading": True` on those that begin hidden. Then surface each one by name in a system message appended to `messages` (Python):

```python
{"role": "system", "content": [
    {"type": "tool_addition", "tool": {"type": "tool_reference", "name": "get_forecast"}},
]}
```

Check your model as well: Claude Sonnet 5 doesn't support this beta.